# Design review: who calls GitHub in an MCP application?

**Proposal under review.** An application lets users ask Claude about their GitHub repositories. It already has an MCP (Model Context Protocol) server for GitHub, which provides the tools, and an MCP client. The draft design says: "When Claude wants repository data, our server calls the GitHub API, and our code builds the MCP protocol messages by hand."

**Comment 1: the GitHub call is in the wrong component.** In the MCP flow, the actual API call to the external service is made by the MCP server. It fetches the repositories from GitHub, wraps the data in a `CallToolResult`, and returns it through the MCP client to our server.

**Comment 2: hand-built protocol messages duplicate the client.** The MCP client is our access point to all the tools that the MCP server provides. As the bridge between our server and MCP servers, it handles message passing and protocol details for us.

**Comment 3: our server's real job at this step is missing.** When Claude decides that it needs a tool, it responds with a tool use request. Our server has to recognize that response and ask the MCP client to execute the tool, passing along the arguments that Claude specified.

**Revised responsibilities**

| Component | Action when Claude requests a tool |
|---|---|
| Our server | Recognizes the tool use request and asks the client to run the tool |
| MCP client | Sends a `CallToolRequest`, meaning "run this specific tool with these arguments" |
| MCP server | Calls GitHub and replies with a `CallToolResult` containing the execution results |